Olivia's Python batch job summarizes invoices with Claude. She is hunting for a constructor argument that switches on request timing, and she plans to put her monitoring setup at the bottom of the script.

The Anthropic Python SDK needs no such argument. It emits OpenTelemetry spans (timed steps) into the global tracer provider, the object that creates spans. `trace.set_tracer_provider()` makes a provider global:

```python
import anthropic
from opentelemetry import trace
from opentelemetry.sdk.trace import TracerProvider

provider = TracerProvider()
# add span processors and exporters here
trace.set_tracer_provider(provider)

client = anthropic.Anthropic()
```

Order matters: the provider must be registered before the first call that she wants traced, so the setup belongs at the top of the job. She also needs `opentelemetry-sdk` and an exporter installed, since the `anthropic` package's `opentelemetry-api` dependency records nothing by itself. SDK tracing was in beta as of October 13, 2026, so span names and attributes can change.